**Two sources of failure in an async tool loop**

A program that uses async tools on the Claude Messages API answers a slow call at once with a running result, does the work in the background, and sends the outcome afterward as a late result. Failures reach such a loop from its tools and from its requests, and the two need different handling.

*Tool failures* belong inside the conversation. When a quick tool breaks, or a slow tool can't get started, the loop answers that call with a `failed` result and carries on. Letting the exception end the loop is costly. Claude's response is lost, and so are any late results that were about to be sent. The calls behind those results remain `running`, and a later attempt to send the conversation can come back with the `unexpected tool_use_id` error.

*Request failures* are first absorbed by the SDK. Anthropic's Python tutorial program raises the retry count from the default of 2:

```python
client = anthropic.Anthropic(max_retries=10)
```

Ten retries usually use up less than a minute, and more when the API states how long to wait. That covers a brief overload. The loop still ends in two cases: the final retry fails too, or the error is one that the SDK doesn't retry. The program's cleanup code then stops whatever work is running.

For a short job, that outcome may be acceptable. Work that has to survive a longer outage needs a second layer in the application itself. The application catches overload and connection errors and, while calls are running, sends the request again. It pauses between attempts and caps them with a limit.